**We send easy turns to an older, cheaper Claude model to save money. Can we keep doing that and keep the newer model's reasoning on those turns too?**

Not when the older model cannot read the newer model's `thinking` blocks. With preserved thinking on the Claude API, that situation produces `model_binding_mismatch`, the result of the check on whether the current model reads blocks from the model that produced them. It leaves you two options. One is to pin the conversation to the producing model, which means giving up the cheaper route for that conversation. The other is to keep the route and accept that the older model's turns run without the newer reasoning. Editing the history offers no third way, since the mismatch is not an edit. Report it as reasoning lost by routing.